**Two identifiers for one workspace**

A pull request for a garden-planning app adds workspace names to an AWS key policy, and the author pasted in a value starting with `wrkspc_` because it was the identifier he already knew. The reviewer should send it back.

The policy belongs to the app's customer-managed encryption keys (CMEK) setup on Claude Platform, in which a key in AWS KMS wraps the data keys that encrypt stored data. An AWS KMS key policy can name workspaces, and it does so by compartment ID. A compartment ID is a UUID that Anthropic gives each workspace for encryption. It is a different value from the workspace ID, which is the one with the `wrkspc_` prefix. The fix is to replace the `wrkspc_` value with that workspace's compartment ID.